**What do Claude Code contribution metrics show?**

Contribution metrics, which Anthropic introduced in public beta on January 29, 2026, integrate with GitHub to surface three data points:

- **Pull requests merged:** tracks pull requests (PRs) created with and without Claude Code assistance.
- **Code committed:** shows the lines of code committed to your repositories with and without Claude Code assistance.
- **Per-user contribution data:** helps you identify adoption patterns across your team.

The first two cover both assisted and unassisted work, so the dashboard shows what was done with Claude Code next to what was done without it.